**Isolation for the bash tool**

Isolation is the main security control for Claude's bash tool on the Claude API. It means running the shell session in a separated environment, such as a container or a virtual machine, as the least-privileged user that can still do the work. The need comes from how the tool operates: Claude names a command in a `tool_use` block, and the application runs whatever was requested. Every such command has to be treated as untrusted input.